**I'm new to connectors. If I add Nimble to Claude, how many tools do I get? I assumed it would be just one search function.**

There are 18, so considerably more than one. The Nimble connector for Claude, which provides real-time web search and extraction, lists its tools by name on its Claude marketplace page. Five of them stand outside the larger families: nimble_search, nimble_extract, nimble_extract_async, nimble_map and nimble_task_results. The other 13 fall into two groups that you can spot by their names. Four are crawl tools, such as nimble_crawl_run, and nine are agent tools, such as nimble_agents_run. The search function you expected is nimble_search.